Getting online in minutes is a promise made on one page of the Claude marketplace, and that page applies it to everything between a landing page and a full online business. The claim appears in the listing for the Wix connector, which also says that Wix helps its users grow.